A logistics developer named Tunde has built a shipment-tracking plugin whose scripts call helpers in a `shared` folder at the top of his repository. It all runs on his laptop, and he wonders whether strangers who install it will get those helpers too.

They won't. People who install a plugin from the Claude plugin directory receive only the plugin folder, the folder that contains the manifest `.claude-plugin/plugin.json`. Anything the plugin runs must live inside that folder, so Tunde moves the helpers in beside his scripts before submitting.

The rest of his repository still matters. When he selects **Validate** in the developer portal at claude.ai/directory/manage, most checks read the plugin folder, but a few also read the rest of the repository, such as the limit on repository size and the rules for `.gitattributes` files.